How do you raise the cap on tool calls? A developer at a music distributor wants to know, because the agent that retags a huge track catalog keeps stopping partway through. Every tool that it uses comes from an MCP server.

The cap can't be raised. In self-hosted Claude Managed Agents, a turn ends with `tool_use_limit_reached_error` once the primary thread has produced 500 replies in a row that called tools, with no answer from a worker or a client between them. A worker is the process that runs tools such as `bash`, so an agent that calls only MCP tools can reach 500 without ever hearing from one.

The way forward is to send a `user.message`, which continues the session. If the client sends it automatically, set a session budget, or spending is unlimited. The same error has a different cause when its message begins with `This turn stopped because 5 model responses`.